An orchard cooperative's harvest-planning script cuts the reason for a failed Claude API call out of the error body with a chain of `grep` and `cut`. The chain is brittle, and its author wants only the one readable line.

The `ant` CLI, which exposes Claude API resources as shell subcommands, shapes errors the way it shapes successes. On a successful response, `--transform` extracts fields with a GJSON path. Its counterpart for a failed request is `--transform-error`, which takes a path into the error response:

```sh
ant beta:agents retrieve --agent-id bogus --transform-error error.message -r
```

Here the path `error.message` picks the field, and `-r` yields it as bare text. The method, URL and status go to stderr. The message also goes to stderr from `ant` 2.17.0, and to stdout in earlier versions, so the script has to capture the stream that matches its version.